A 400 from Claude Sonnet 5.6 or Claude Opus 5.6 can come from asking for Fast Mode on a platform where it isn't offered. Both models reject the request in that case, and the only exception is a platform for which the Fast Mode page lists the option. The field that triggers this error on Claude Platform is `speed` with the value `"fast"`:

```json
{"speed": "fast"}
```

If the platform has no listing for it, leave `speed: "fast"` out of the request body.